The `custom_id` key sits beside `params` in every request hash passed to `client.messages.batches.create` in the Claude Ruby SDK. It holds a string chosen by the developer, such as `"request-1"`.

```ruby
requests = [{
  custom_id: "request-1",
  params: {
    model: :"claude-opus-5-6",
    max_tokens: 16000,
    messages: [{ role: "user", content: "Summarize climate change impacts" }]
  }
}]
batch = client.messages.batches.create(requests: requests)
```

When the results are read, the same string reappears as `entry.custom_id`. Message Batch results can arrive in any order, so this value is what identifies the request behind each result.